**Q: New to this. What's the smallest config that sends Claude apps gateway traffic straight to Anthropic?**

Add one entry to the `upstreams` list in `gateway.yaml`, the section that says where inference goes. It needs `provider: anthropic` and an API key from the Claude Console (https://platform.claude.com):

```yaml
upstreams:
  - provider: anthropic
    auth:
      api_key: ${ANTHROPIC_API_KEY}
```

You can leave out `base_url`, because it defaults to `https://api.anthropic.com`. The `${ANTHROPIC_API_KEY}` reference pulls the key from an environment variable when the gateway boots, and boot fails if that variable is undefined. This snippet covers only the upstream. A complete file also needs the other four required sections: `listen`, `oidc`, `session`, and `store`.